Services bought from a third-party cloud provider sit outside Anthropic's Business Associate Agreement (BAA), and coverage questions about them go to the cloud provider and the Anthropic account team. Covered Models, the ones like Claude Fable 5 that need 30-day data retention, can still be reachable there without BAA coverage from Anthropic. That is the position of Claude Code on standard retention through a third-party API, a configuration that refers to Google Vertex only.